**Unchecked MCP calls and servers that grow**

*A third-party MCP server we barely know exposes three harmless-looking tools. Any reason not to let them all run freely?*

There are two. First, the `always_allow` permission policy in Claude Managed Agents (beta) runs tool calls without any check, so it belongs only on an MCP server that you trust. Second, the three tools you see today aren't the limit of what you are allowing. A policy set in `default_config.permission_policy` on the `mcp_toolset` entry covers the server's tools, including tools that the server adds later, and those would run unchecked too. For a server you barely know, consider `auto`, where the Managed Agents server allows, denies or asks about each call, or `always_ask`, where every call waits for your approval.